Viewer analytics, message analytics and transcripts for a streaming event can each be requested through a named tool in Claude. For analytics there are `get_event_analytics_viewers` and `get_event_analytics_messages`, and for transcripts there are `get_event_transcript` and `list_event_transcriptions`. The plugin that supplies these four tools is Restream, which the Claude marketplace lists for creating and managing live streams on 30+ destinations.